**I've been putting together competitor analyses for years, and a single search never gets me there. Does the Keenable plugin for Claude have anything for bigger jobs where I need citations at the end?**

It does: the skill called keenable-deep-research. The plugin's listing in the Claude marketplace says that this skill runs multi-source web research with Keenable and synthesizes a cited answer. Market and competitor analyses are among the uses that the listing names, together with literature reviews, due diligence, and detailed comparisons that one search can't cover. The Keenable plugin includes a second skill, keenable-web, for searching and reading the web, but keenable-deep-research is the one meant for the multi-source, cited work you describe.